For a pilot with executive assistants, an administrator at a publishing house wants Claude to work with mail and calendars only. He typed the permissions as a JSON list called `scopes`, and Claude Desktop refused the entry.

The local Microsoft 365 connector in Claude Desktop on 3P, which calls Microsoft Graph from the user's device, has an optional field for this named `scope`, in the singular. It holds delegated Microsoft Graph scopes separated by spaces, and the connector requests them instead of its default read set. The app rejects an entry that has a `scopes` array, so he writes one string in the `managedMcpServers` entry:

```json
{
  "name": "Microsoft 365",
  "server": "microsoft365",
  "tenantId": "DIRECTORY_TENANT_ID",
  "clientId": "APPLICATION_CLIENT_ID",
  "scope": "User.Read Mail.Read Calendars.Read offline_access"
}
```

The scopes that the connector requests must also be added to the local-mode app registration as delegated permissions, with admin consent granted.